**I'd like to try the Claude Cookbook example on dynamic workflows, but I'm wary of the bill. How much does it cost, and what does it do?**

The notebook "Orchestrate subagents at scale with dynamic workflows," published July 22, 2026, costs roughly $2 to $4 in API usage to run end to end. Expect more if a stage fails and the run retries. The workflow run prints its cost when it finishes. The notebook uses the Python Claude Agent SDK to trigger a Claude Code dynamic workflow that fact-checks a draft investor update against source documents, with this model setting:

```python
MODEL = "claude-sonnet-5-5"
```

Workflows spawn many subagents, which is why they use meaningfully more tokens than a single-agent session.